**Planning for a spending limit that may be needed later**

Teams that might want to limit a Claude Managed Agents (beta) session's list cost should create the session with a budget and keep it in place. An update can't introduce a cap where none exists, whether the session started without one or had it removed along the way. The rule behind both outcomes is the same: an update with a non-null `budget` (`Budget` for Go and C# callers) is accepted only on a session that currently has one.